`tool_configuration` could be omitted from a server definition in `mcp-client-2025-04-04`, the deprecated version of Claude's beta MCP connector, which links the Messages API to remote Model Context Protocol (MCP) servers. Omitting it meant that all of the server's tools were enabled. After migration to `mcp-client-2025-11-20`, such a server gets an MCPToolset, the tool configuration object in the `tools` array, with no `default_config` and no `configs`:

```json
{
  "tools": [
    {"type": "mcp_toolset", "mcp_server_name": "example-mcp"}
  ]
}
```